Over several months, a DevOps consultant has piled up skills in Claude Code for one client after another. He suspects many are dead weight that takes up context, and he has started a spreadsheet to guess which ones he still needs.

A built-in command does the job of that spreadsheet. Claude Code 2.1.261, released September 4, 2026, added `/skill-doctor`:

```
/skill-doctor
```

The command shows which loaded skills go unused and what they cost in context. With both pieces of information in view, he can decide which skills to prune, starting with those that are unused and expensive. He runs it at the Claude Code prompt on version 2.1.261 or later.